Which version wins? At a catering company, an admin edits a channel's Claude instructions in claude.ai at 9:00, and a deploy job writes the same setting at 9:05. The job uses the Python SDK and the Claude Tag API, a beta for Claude Enterprise organizations that configures Claude Tag, Claude's teammate role in Slack:

```python
import anthropic

client = anthropic.Anthropic()

channel = client.beta.organization.claude_tag.slack_channels.create(
    slack={"workspace_id": "T01ABCD2EFG", "channel_id": "C05HJKL6MNP"},
    settings={"instructions": "Answer in the language of the question."},
)
```

For a channel that is already set up, this request replaces the settings it sends and keeps the others. The 9:05 value applies because it came later, not because it came from code. The later change wins whether it arrives from the API, claude.ai, or Slack, and none of the three has priority. If someone edits that setting in Slack at 9:10, their value replaces the job's.